Bring Your Own PIN (BYOP) is a Zoom Cobrowse SDK option that replaces Zoom's auto-generated PIN with a custom code created by the app. The code has 1-10 characters, made up of letters and numbers, and the agent enters it to connect. Using BYOP takes two steps. The JSON Web Token (JWT) payload must contain `"enable_byop": 1`, and the PIN must be passed when the session starts:

```javascript
session.start({
  customPinCode: 'MYPIN123',
  sdkToken: token
});
```